The per-client session report at a translation bureau ran for months and then started failing, with no code change, once its busiest clients had built up a long history.

The cause is a ceiling in the Claude Compliance API. On `GET /v1/compliance/apps/sessions/remote`, which lists sessions that run in the cloud, the `project_ids[]` filter works only while the named projects hold 5,000 sessions or fewer in total. Beyond that, the response is a 400 `invalid_request_error`:

```text
The projects in project_ids[] have too many sessions to list by project. Send fewer projects, or list without project_ids[]: each session names its project in claude_project_id.
```

The developer splits the projects across smaller requests. If a request names just one project and it is over the ceiling, the message's second sentence starts with `List without project_ids[]`. The report then lists unfiltered and matches on `claude_project_id`, accepting that the unfiltered list leaves out some sessions.